**What is the CLAUDE.md file in the chief_of_staff_agent folder of claude-cookbooks?**

It is the project context file for the example Chief of Staff agent, one of the Claude Agent SDK recipes in Anthropic's claude-cookbooks repository on GitHub. The full path is `claude_agent_sdk/chief_of_staff_agent/CLAUDE.md`, and the file is titled "CLAUDE.md - Chief of Staff Context". Its subject is TechStart Inc, a sample company that gives the agent a business to work with. The figures, people and decisions recorded for TechStart Inc are all sample data for the example and do not describe a real business.